**I assumed `acceptEdits` in Claude Code lets file operations through, and that `dontAsk` means "just do it." What happens to something like `rm -rf ~` in those modes?**

Neither mode runs it silently. `rm -rf ~` is a critical-path removal, meaning an `rm` aimed at a location Claude Code treats as dangerous to delete, and each permission mode has a default for those:

- `default` (Manual mode): Claude Code asks you to approve it.
- `acceptEdits`: Claude Code also asks you, even though this mode runs edits and common filesystem commands without prompting.
- `dontAsk`: Claude Code denies it. The name means no prompts, not blanket approval.

In some permission modes, an ask rule or a `PermissionRequest` hook can change these defaults.